Orchestrating multiple models, building deeper firm-specific intelligence, and turning point capabilities into end-to-end agentic workflows became the priorities at the finance AI company Rogo once the underlying models matured. Before that, Head of Product Strib Walker told Anthropic, the task had simply been to show that frontier models were capable of serious finance work. He credited this shift with producing two results: a deeper integration of Claude into the platform and the agent orchestrator called Felix.